# Troubleshooting Claude Code auto mode: unavailable, or blocking internal work

Auto mode has a classifier review Claude Code's tool calls instead of prompting you for routine permissions. These entries cover three common problems.

## Claude Code says auto mode is unavailable

All users on every provider can use auto mode. That includes the Anthropic API, Claude Platform on AWS, Amazon Bedrock, Google Cloud's Agent Platform, Microsoft Foundry, and signed-in Claude apps gateway sessions. Check the full requirements, which also cover supported models and the organization-level control on Team and Enterprise plans.

## A write to the team bucket is blocked

This is the default behavior. Only the working directory and the current repo's configured remotes are trusted at the start. Writing to a team cloud bucket or pushing to your company's source-control org stays blocked until you list the destination in `autoMode.environment`, the setting that defines trusted infrastructure. The `/auto-mode-setup` command generates environment entries.

## The entry was added, and the block continues

Look at which file holds your `autoMode` block. The classifier doesn't read it from `.claude/settings.json` or `.claude/settings.local.json`. Both project files sit in the repo directory, where a checked-in repo or a build step could otherwise plant its own allow rules. If your block is in `.claude/settings.local.json`, move it to `~/.claude/settings.json`.

The classifier reads `autoMode` from these places:

| Location | Purpose |
| :- | :- |
| `~/.claude/settings.json` | One developer's personal trusted infrastructure |
| Managed settings | Trusted infrastructure distributed to every developer in the organization |
| Inline JSON through the `--settings` flag or Agent SDK | Overrides for a single invocation in automation |